Priya runs engineering at a startup that sells an AI writing assistant, built on Claude, to marketing agencies. Every request leaves her backend looking the same, and she wants each call to carry a marker showing which agency it was made for.

User profiles are the feature Anthropic offers for this. A user profile lets a platform that builds products on Claude assign an opaque identifier to each of its end customers. Priya's team creates a profile for each agency and receives an ID from Anthropic. From then on, the backend sends that ID with every request it makes on that agency's behalf. Work done for a second agency carries the second agency's ID. Because the identifier is opaque, it holds no details about the agency itself.